Three questions tell you whether an existing Claude Platform workspace can follow the standard steps for turning on Enterprise Frontier Safeguards (EFS) for customers. Is it linked to one customer? Then the rules for linked workspaces apply. Is it the Default Workspace? The steps work for other existing workspaces but not that one. Finally, check its retention: EFS can't be turned on, and a new workspace is needed, when the existing one is on Legacy zero data retention (Legacy ZDR).